A scientist with about 3 hours to spend who wants a structured way to learn an AI-fluent approach to research work can find it on Claude Academy. The program runs to 40 lessons, carries a beta label, and is titled AI Fluency for Scientists. Anyone hoping for a completion badge should know that this course awards none.